**Finding the sessions you marked for review**

Suppose some agent sessions in a project deserve a second look later. With the Python Agent SDK, you mark one now with a label such as `"needs-review"`, and on a later read you loop over the project's sessions and keep those whose `tag` matches. The marking step is `tag_session(sessions[0].session_id, "needs-review")`, where `sessions` comes from `list_sessions()`. The retrieval step filters `list_sessions()` results on `session.tag`:

```python
from claude_agent_sdk import list_sessions

for session in list_sessions(directory="/path/to/project"):
    if session.tag == "needs-review":
        print(session.summary)
```